After a reorganization, legal operations manager Yusuf has a short list: a different law firm, a relocated handbook file, and a new schedule for checking employee leave. He needs to know where each lives.

The employment-legal plugin in Anthropic's anthropics/claude-for-legal repository stores them in its practice profile, editable through `/employment-legal:customize`:

- **People:** HR partners, people team lead, outside counsel, escalation chain, investigation sponsor.
- **Handbook:** handbook file path, state supplements approach, review cadence.
- **Investigation preferences:** privileged labeling, interview protocol, audience-specific summary templates.
- **Workflow:** matter workspaces, leave tracker cadence, expansion project paths.
- **Integrations:** HRIS, Slack and document storage status, with fallbacks.

Yusuf's law firm goes under outside counsel in People, the file location under Handbook, and the leave schedule under leave tracker cadence in Workflow.